Fifty tool calls do not have to mean fifty trips back to the model. If Claude needs, say, the price of each item on a long shopping list, it can call your pricing tool from code inside the code execution container, which removes the model round trip for every individual call. The Claude Platform feature that permits this is programmatic tool calling.